**Readability is tested before history**

Consider a Claude API request that changes models and also alters an earlier message while carrying `thinking` blocks from past turns. For each block, the API starts with readability: can the model handling this request read reasoning from the model that wrote it? The question of whether the conversation ahead of the block stayed the same comes only afterward. In preserved thinking, the earlier test is the model check and the later one is the prefix check.